**Comparison: the individual limit and the pooled budget in Claude**

A member of a group that has a Claude pooled budget is subject to two controls together. The individual limit is the member's own. The pooled budget, or pool, is a single monthly amount that the whole group draws on.

| | Individual limit | Pooled budget |
|---|---|---|
| Who it covers | One member | The whole group |
| What counts against it | Every request from that member | Every request from the group's members |
| When it stops a member | When the member's own limit runs out | When every pooled budget the member can use is used up |

The table shows an asymmetry in the last row. A member's own limit stops that member as soon as it runs out, whereas the pooled condition refers to every pooled budget that the member can use.

Anthropic's stated reason for adding the pool concerns groups in which usage varies from person to person. It says that with one shared amount, people who use Claude heavily are less likely to reach an individual limit early in the month while others leave budget unspent. Individual limits stay in force alongside the pool, since each request is charged to both.

The size of the pool has a built-in starting point. When a pooled budget is being set up, setup looks at the group's recent usage and suggests an amount from it.